**I'm the Primary Owner of our Claude Enterprise organization. We re-added an employee with her old email, and her projects are missing. Can I transfer them back to her?**

There is no way to do that. In a Claude Team or Enterprise organization, previous projects and their associated chats cannot be restored or transferred back to a user's account when the user is added back with the same email address.

As Primary Owner, you can export the member's project data and chats. Be aware that custom data retention settings may affect this, so any retention settings that your Enterprise organization has configured are relevant to the export.